**What stop reason does an interrupted turn report?**

Stopping an agent mid-turn produces no special stop reason in Claude Managed Agents, which is in beta. The idle event that closes the interrupted turn looks, in its stop reason type, like the one after a normal completion: `session.status_idle` arrives with `stop_reason.type` set to `end_turn`. A client loop that breaks on `end_turn` therefore exits after an interrupt as well. The `user.interrupt` event itself appears on the stream once the agent has applied it.